An editor laying out an annual report is tempted to shrink the chart captions so everything fits on one page, and the same report will also be published on screen. She wonders how small is too small. The sample brand guide `REFERENCE.md` in the applying-brand-guidelines skill, found in Anthropic's claude-cookbooks repository and written for the made-up Acme Corporation, sets size floors as part of its accessibility standards. Body text must be at least 11pt in print or 14px in digital form. Caption text may be smaller, but no less than 9pt in print or 12px digital. Under those rules, a printed caption at 8pt would be too small, and so would on-screen body text at 12px, since 12px is the caption minimum and body text needs 14px.